"Download artifact content" is the Claude Compliance API endpoint that downloads the content of an artifact version for compliance purposes. It is a GET request, and the version to download is named by the `artifact_version_id` placed in the path just before the final `/content` segment.

```
GET /v1/compliance/apps/artifacts/{artifact_version_id}/content
```